**No admin step before Claude can act on a personal Microsoft account**

Nobody has to switch anything on before Claude can take actions, such as sending mail, in a newly connected personal Microsoft account. Personal accounts, which people connect on Free, Pro, Max, and Ultra plans, have no admin setting for this, so the write tools of Claude's Microsoft 365 connector are there from the moment of connection. Immediate availability doesn't remove three controls: the attachment restriction, rate limits, and attribution remain in force.